**Request interception: checking traffic beyond `navigate`**

Request interception lets a driver, the code that operates the browser for Claude's browser toolset (beta in the Python and TypeScript SDKs), judge requests that don't come from `navigate`. The check lives in a request hook, which the automation library invokes ahead of each request. Have the hook call the function your URL policy already relies on, so only one copy of the rules exists. Three kinds of traffic bypass such a hook: WebSocket handshakes, service-worker requests and redirect hops. Block service workers, and inspect the other two with a hook that can see them.